**Tool call stuck waiting for confirmation. Can I just auto-approve everything?**

*My Managed Agents workflow loop runs overnight with nobody watching, and it froze on a permission prompt. I assumed those time out.*

They wait indefinitely unless your client answers. In Claude Managed Agents (beta), a call pauses for confirmation under `always_ask`, or under `auto` when no determination was made. A loop that follows dynamic workflow runs needs a branch that answers every event of these types whose `evaluated_permission` is `ask`:

- `agent.tool_use`
- `agent.mcp_tool_use`
- `agent.custom_tool_use`

Since your job is unattended, that branch should deny. Never write one that allows every call: blanket approval turns `always_ask` into always allow.